**`MCPServerName`: the link between a toolset and its server**

`MCPServerName` is a field of `anthropic.BetaMCPToolsetParam` in Anthropic's Go SDK. For the beta MCP connector of the Claude API, its value must be the `Name` of an entry in `MCPServers` in the same request. The connector needs both pieces together, the server entry and the toolset in `Tools`:

```go
MCPServers: []anthropic.BetaRequestMCPServerURLDefinitionParam{
    {URL: "https://mcp.example.com/mcp", Name: "my-server"},
},
Tools: []anthropic.BetaToolUnionParam{
    {OfMCPToolset: &anthropic.BetaMCPToolsetParam{MCPServerName: "my-server"}},
},
```

They are sent with `client.Beta.Messages.New` and the `AnthropicBetaMCPClient2025_11_20` beta.